**Question:** Writing our runbook for a compromised Claude Enterprise MCP tunnel. We have three installs. Where do logs go, and must the copy to our secure storage finish before teardown?

**Answer:** The engineer saves logs to `~/tunnel-logs.txt` and picks a different file name for each further install or project, so three installs mean three files. Budget 1 minute at most.

These files can hold sensitive data, so copy each one to a safe system. That copy must not delay stopping the tunnel stack, which happens as soon as an Owner has archived the tunnel. If the transfer hasn't happened by then, stop the stack and copy the files right after.